A research navigator at a Boston hospital keeps a binder of open studies for doctors who want to refer patients, and it is always out of date. Down the hall, a physician who leads studies is looking for partners at other institutions.

The ClinicalTrials.gov connector, which gives Claude access to the NIH/NLM trial registry, suits both. Clinical research coordinators, trial recruiters and research navigators use it to screen institutional patient populations for eligibility and to find recruiting studies for referral programs. The navigator might ask Claude: "Find recruiting Phase 3 diabetes trials with HbA1c eligibility criteria between 7-10% for our Boston research site".

Principal investigators and site coordinators use the same connector to find collaborators, see which sites are most active in a disease area and verify investigator track records. Each connects it in Claude under Settings > Connectors.